**Troubleshooting cost in a Managed Agents multiagent session**

These entries cover Claude Managed Agents (beta), where a coordinator agent delegates to the agents on its roster. Code uses the Python SDK.

**Symptom: delegation works, but all the reading is billed at the large model's rates.**
Check whether `{"type": "self"}` is the only roster entry. That entry produces copies of the coordinator, which take self-contained sub-tasks and report back for the coordinator to combine. A copy shares the coordinator's model, system prompt and tools, so copies of a `claude-opus-5-6` coordinator also run on `claude-opus-5-6`. To lower the price of reading, add a separate worker agent. Roster entries are references, so a listed worker uses the `model`, `system` and `tools` of its own configuration and is billed at its own model's rates.

**Symptom: a copy of the coordinator never splits its task among other agents.**
This is by design. Further delegation is the capability that copies do not receive.

**Symptom: the spending cap is a hundredth of what was intended.**
The budget amount is in cents and is written as a string. A value of "25" means 25 cents. A $25.00 cap needs "2500", as in this complete session call:

```python
session = client.beta.sessions.create(
    agent=agent.id, environment_id=env.id, async_tools={"type": "enabled"},
    budget={"type": "limit", "max_list_cost": {"amount": "2500", "currency": "USD"}},
)
```

Here `agent` is the coordinator and `env` is an existing environment.

**Question: are workflow runs paid for outside the cap?**
No. Workflow runs, which handle work with many pieces, are included in the session's `max_list_cost` limit.